Message Batches, Models, Admin, Compliance, and Usage and Cost are five API endpoints that Amazon Bedrock's `bedrock-mantle` endpoint does not provide. Claude in Amazon Bedrock does serve the Messages API there, at `/anthropic/v1/messages`, but support for that API does not extend to these five. Calls to any of them have no counterpart on `bedrock-mantle`.